**Q: Organization plugins have create, update and delete in the Rust SDK, so I figured connectors do too. Where's `connectors().create`?**

There isn't one. In the Anthropic Rust SDK, the beta accessor `client.beta().organization().connectors()` has only two methods of its own, and both are `GET` calls.

`retrieve(ConnectorRetrieveParams)` sends `GET /v1/organizations/connectors/{connector_id}` and returns one `BetaConnector`. `list(ConnectorListParams)` sends `GET /v1/organizations/connectors` and returns `Page<BetaConnector>`. Use `retrieve` when you have a `connector_id` and `list` when you want a page of connectors.

```rust
// params: ConnectorRetrieveParams
// returns BetaConnector
client.beta().organization().connectors().retrieve(params).await
```